Hannah is a QA engineer writing an automated test for a tool that clears out agent sessions on Amazon Bedrock. She wants two assertions: that the reply really reports a removal, and that it refers to the session the test asked about.

Both checks come from the object returned by the beta Delete Session (Amazon Bedrock) endpoint of the Claude API. A call to `DELETE /anthropic/v1/sessions/{session_id}` returns a `BetaManagedAgentsDeletedSession`, the confirmation that a Managed Agents session was permanently deleted. Its `type` field has the value `"session_deleted"`. Its `session_id` field is a string holding the ID of the deleted session.

Hannah asserts that `type` equals `"session_deleted"` and that `session_id` equals the identifier placed in the request path. She leaves the deprecated `id` field out of the test.